Values of the `.type` property on Claude API SDK errors are lowercase strings that name the API's error category. Examples include `"invalid_request_error"` (HTTP 400, invalid request format or parameters), `"authentication_error"` (401, invalid or missing API key), `"rate_limit_error"` (429, too many requests or a monthly spend cap) and `"overloaded_error"` (529, API temporarily overloaded). These four are examples, and other type strings exist, so a handler should allow for values outside this set.